A school IT administrator, Hannah, schedules Claude Code to summarize server logs at three in the morning. No person and no approval program is around at that hour, and she wants any action that would need someone's permission to be turned down.

The `--permission-prompts` flag sets who answers permission prompts in print mode, the non-interactive mode started with `-p`. Its default value is `host`. Under `host`, Claude Code sends each prompt to the Agent SDK host or to the MCP tool named with `--permission-prompt-tool`.

Hannah's job has neither, so she passes `none`, the value meant for runs where nobody can answer:

```bash
claude -p --permission-prompts none "query"
```

With `none`, Claude Code denies the prompts instead of sending them to a host or tool.